**Shortening the window in which a tunnel's CAs can be changed**

Power to add a certificate authority (CA) to a Claude Enterprise MCP tunnel, or to revoke one, rests with anyone who has a live setup token. That power ends only when the token expires or is revoked. Nothing breaks by ending it early: a Docker Compose install that is already running has no use for the setup token, and its certificate renewals work without it. The credential that stays on the host is the connect token, stored at `data/connect-token`. Installs that chose the **Setup token** option should get the setup token revoked right after setup succeeds.